An engineer at a travel agency has been granted access to a job that reorganizes his agent's stored memories. His manager asks three things: which model can run it, how they will know it finished, and how it is charged.

The job is Dreams, a research preview in Claude Managed Agents that reads a memory store and past session transcripts and writes a new, reorganized store. In the research preview it supports `claude-opus-5`, `claude-fable-5`, `claude-opus-4-8`, `claude-opus-4-7`, `claude-sonnet-5` and `claude-sonnet-4-6`.

Because a dream runs asynchronously, he follows its status, which is one of pending, running, completed, failed or canceled. Billing is at standard token rates, and the `usage` field reports the totals, so he can give his manager the token count for each job.